**Claude API, preserved thinking, keep-tail compaction. Which split points don't break the thinking?**

Two positions meet the cut rule. Keep-tail compaction (beta, header `compact-2026-09-04`) summarizes the older part of a conversation and resends the newest turns word for word after the summary block. If you return thinking blocks to a model with preserved thinking, one of the conditions for kept thinking restricts where you divide the history. These cuts satisfy it:

1. Right after an assistant reply, so that the kept tail opens with the next `user` message.
2. At the end of a request that you already sent: compact that request's `messages` and keep whatever came later.

Either choice settles the cut condition only. The other conditions for kept thinking must hold too.